Before promising a delivery date, a developer at a moving company wants to know whether the team can start today. The plan is for a Claude agent, built on the API, to call crew-scheduling tools on a server at a private address.

The feature to look at is MCP tunnels on Claude Platform. A request travels over an outbound connection to the tunnel edge, through inner TLS from Anthropic to your proxy, and on to the upstream MCP server that hosts the tools.

MCP tunnels on Claude Platform are in research preview, and trying them requires requesting access first. The form is at https://claude.com/form/mcp-tunnels. If the company were using Claude Enterprise instead, it would follow the separate documentation titled "MCP tunnels in Claude Enterprise".